**Refused review requests in Manual mode**

A refused review request occurs when the LLM gateway or the model provider rejects a request that asks for the provider's safety review. For a Claude tab session in **Manual** mode in Claude Desktop 19.28495.1 or later, the usual response is a retry: the session sends the request again without asking for the review, and commands then run with no review. The retry doesn't follow every error. After some errors, such as `401`, the turn fails instead.